**Question:** How is the web fetch tool declared in the Claude Messages API, and does it take the same options as web search?

**Answer:** The `web_fetch_20250910` version goes in the `tools` array of `POST /v1/messages` with its own `type` and the name `web_fetch`:

```json
{"tools": [{"type": "web_fetch_20250910", "name": "web_fetch"}]}
```

Its options overlap with web search but aren't identical. The ten optional fields are `allowed_callers`, `allowed_domains`, `blocked_domains`, `cache_control`, `citations`, `defer_loading`, `max_content_tokens`, `max_uses`, `strict` and `url_sources`. Three of them, `citations`, `max_content_tokens` and `url_sources`, are not listed on the `web_search_20250305` tool. In the other direction, `user_location` belongs to `web_search_20250305` and is not listed on `web_fetch_20250910`. The name `web_fetch` is how the model calls the tool and how it appears in `tool_use` blocks.